To benchmark a hiking-route research agent, a developer adds up only the seconds spent waiting on the model and ignores the slow map lookups in between. The result cannot be set beside Anthropic's elapsed-time figures for Claude Opus 5.5, which define time differently.

There, time is wall-clock time for an attempt, from its first request to the end of the last request by any agent, with tool runs included, averaged over a task's attempts. A typical-task figure takes each task's ratio between two configurations and reports the median of those ratios.

Anthropic reports ratios rather than minutes because the test harness's tools set part of the time, and another developer's tools will run at a different speed. For the hiking agent, the matching method is to time whole attempts, lookups included, under both configurations, compute a ratio per task, and take the median.